Teachers were "asking for more ways to integrate AI-powered feedback and analytics into their teaching," said CEO Esan Durrani in Anthropic's case study, describing uptake that went beyond his company's expectations. What teachers could already do was follow student progress, hand out targeted study materials and get AI-powered analytics on how a class is performing. The platform offering these features is StudyFetch, built on Claude.